**Per-directory `CLAUDE.md` in Claude Code**

A per-directory `CLAUDE.md` is a Claude Code instruction file stored inside a directory, alongside that directory's code, for example `packages/api/CLAUDE.md`. It loads at launch when you start Claude from that directory. In other cases, such as a session started at the repository root, it loads on demand. This approach fits repositories where each directory's owners maintain their own conventions and where the instructions should be versioned together with the code they describe.